**Keeping a Claude-driven browser off local and private addresses**

Loopback, link-local, and private ranges should be unreachable from a browser that Claude controls, unless reaching them is something the task needs. Public destinations deserve a limit as well: permit only the hosts on a domain allowlist, and put the enforcement in the network layer. Traffic originates from your infrastructure, which means a visited site observes your executor's network identity. These precautions apply to the Claude API's browser use tool, added to `tools` as `browser_toolset_20260801`, whose calls all run on your application's side.